**Q: I'm deciding whether to spend time on Claude Academy's "Introduction to Evals". What will I be able to do when I finish it?**

The course has two stated outcomes. First, you should be able to choose a model and a prompt from evidence. That evidence comes from an eval, which the course defines as a test on your own cases that gives you a number to decide from. Second, you should be able to keep checking after launch, so the testing does not end on the day you ship. Along the way you see how a fictional engineering consultancy named Meridian built and ran an eval for one prompt, and afterwards you build your own eval in the same way.